**Q: What does the signaling socket in Zoom RTMS actually do?**

The signaling WebSocket is Phase 1 of an RTMS connection, the control plane. The Zoom plugin's RTMS architecture reference in anthropics/knowledge-work-plugins assigns it five jobs. It authenticates, validating the signature and establishing the session. It handles media server discovery by returning the media server URL in its handshake response. It carries the commands that start and stop streaming. It keeps itself alive with heartbeats, using msg_type 12 and 13. Finally, it delivers event notifications, such as a participant joining or leaving, or sharing starting or stopping. The audio, video and other media travel on a separate media WebSocket.